# Governing AI agents in Claude with Willow and WithWings

The Claude Compliance API, available to Claude Enterprise plans and Claude Platform customers, gives security and compliance platforms access to data about an organization's Claude activity. Two of the platforms that have built on it, Willow and WithWings, concentrate on AI agents, and they approach the subject from different ends.

## Willow: identity and access

Willow's starting point is the agent itself. Each AI agent receives an identity, along with permissioned access to the tools and skills that are right for it, and a full audit trail accompanies that access. Connecting Willow to the Compliance API carries the same governance over to Claude usage. The security team can then see agent activity across the organization and also control it.

## WithWings: discovery and drift

WithWings begins by finding out what exists. It uses the Compliance API to discover the AI agents and sessions in a Claude Enterprise environment, and it maps their identities, their permissions and their integrations. It then assesses whether each agent's actions remain aligned with the purpose that the agent originally had. A gap between that intent and the agent's actual behavior is called drift, and WithWings detects it.

## How the two differ

Willow answers the questions "which identity does this agent have, and which tools and skills may it use?" WithWings answers "which agents and sessions are present, and is each agent still doing what it was meant to do?" The WithWings integration is described for Claude Enterprise environments specifically. Each vendor has a setup guide for its integration.